**My manager thinks going from Google managed to Anthropic managed Claude on Google Cloud is a one-line client change. Is that all of it?**

The client swap is one step of six. Migrating from Claude Models on Google Cloud (Google managed) to Claude Models on Google Cloud (Anthropic managed) takes these steps:

1. Complete account setup.
2. Grant `roles/claude.user` to each identity that makes calls, and set your project and workspace ID as environment variables.
3. Install the SDK package that provides the new client.
4. Replace the import and the client.
5. Check model IDs and features.
6. Run a test request, then your own code.

Check the new offering's rate limits before production traffic moves. If any workload relies on a zero data retention (ZDR) arrangement, review the data retention terms before moving it.